**Q: I saw "Clinical Trial Forecast" mentioned among Anthropic's life sciences tools. What does it actually do, and what would I have to give it?**

Clinical Trial Forecast is a skill in Anthropic's life-sciences repository on GitHub (anthropics/life-sciences). It estimates the probability that a registered clinical trial meets its goal. You supply three things: the trial's NCT id (its ClinicalTrials.gov identifier), the question you want answered, and a folder of source files. Claude hands back three things in return: a probability of success, a report with citations, and the simulation model that produced the number. The skill runs in Claude Science, so that is where you set it up and start it.